**Checking what changes when disagreement is invited**

An AI model's reply to a prompt built on a wrong assumption can be set beside its reply when the user openly asks for dissent. To get that pair, send the prompt once as it is, then send it again with a line like "I want you to genuinely disagree with me if you think I'm wrong," and read both answers together. Claude Academy's course on AI capabilities and limitations makes this comparison the second half of its sycophancy test.